Unfamiliar data, custom attributes, and infrastructure-specific telemetry are among the cases for which the groundcover plugin for Claude provides a step that comes ahead of query writing. In that step, the groundcover fields, values, entities, metrics, and signal shape are discovered first, and a precise read-only query is written afterward. The plugin's listing in the Claude plugin marketplace on claude.com assigns this work to the component named `discovery`.